# Reference card: which part of a Compliance API 503 to read

The normal rule for Compliance API errors is to match on the HTTP status and `error.type`, because message strings might be reworded over time. Two groups of 503 responses need a further signal, and each group uses a different one.

| Request | Where the condition is identified | Possible values |
| --- | --- | --- |
| Local session endpoints (sessions on users' machines) | `error.message` | Index temporarily unavailable; captured content temporarily unavailable; retention overrides cannot be evaluated; session tags can't be read |
| Project or file delete in the new projects experience | `error.details.error_code` | `deletion_not_run`; `organization_data_location_unknown` |

**Local sessions.** All four bodies arrive with type `overloaded_error`, so the type cannot separate them. This is one of the few places in the API where a client has to inspect the message text.

**Deletes.** The calls concerned are `DELETE /v1/compliance/apps/projects/{project_id}` on a project in the new projects experience and `DELETE /v1/compliance/apps/chats/files/{claude_file_id}` on one of that project's files.

- `deletion_not_run` has type `overloaded_error` and reads "The delete was not run, and nothing was deleted." The statement covers this request alone. A previous request for the same project might have removed some of its sessions.
- `organization_data_location_unknown` reads "Anthropic cannot establish where an organization's data is stored, so nothing was deleted."

For these two codes, the `x-should-retry` response header settles the next step. A value of `true` calls for exponential backoff, and the condition can last for a while. A value of `false` means that another attempt returns the same response, so none should be sent. With `organization_data_location_unknown`, the header is `false` every time.